**Can a Beta token be invalidated the way connect tokens are? I've handled leaked connect tokens before, but this Claude Enterprise MCP tunnel is a research preview one.**

Not in the same way. A leaked connect token is revoked with **Revoke** in its three-dot menu, but a **Beta token** has no **Revoke**. If the Beta token could be exposed, an Owner (Owner or Primary Owner) rotates it. The Owner opens the tunnel's page from **Organization settings > Tunnels** in claude.ai.

Expect an interruption, because rotating disconnects the tunnel clients that use the token. The Owner also contacts your Anthropic account team. A tunnel whose banner says "This is a beta tunnel" follows different steps, which archive it permanently.